Environment variables for risk detection, which flags risky agent sessions in self-hosted Claude Managed Agents, each match one key in the server's settings file:

| Variable | Key | Controls |
| --- | --- | --- |
| `CMA_RISK_DETECTION__SERVE` | `risk_detection.serve` | Whether the server offers the feature |
| `CMA_RISK_DETECTION__RETENTION_AGE` | `risk_detection.retention_age` | How long reviews and past checks are kept |
| `CMA_CONSOLE__TIMEZONE` | `console.timezone` | Time zone of the daily check and email times |

Docker Compose and Kubernetes are the exception: there, set the keys in the file, not as variables.